Trimming conversation history is unsafe in the middle of a Claude API turn that uses server-side tools such as web search or code execution. A response can begin with a tool result whose call sits in an earlier response, and the API rejects the request with a 400 if the call has gone missing. Code that replaces the previous assistant message with the newest one on each resume can trigger this error. The rule is to keep every `pause_turn` response in `messages`.